Marisol runs curriculum planning for a middle school science department. Her teachers have spent a year asking AI for help separately, and she notices that nothing accumulates. Each new unit starts from a blank page, and decisions from the fall have to be reconstructed from memory in the spring.

Claude Academy's course "Building effective human-agent teams" describes what changes under multiplayer AI, where humans and AI agents work side by side in a shared space. Requests such as summarizing meeting decisions or updating the calendar are visible to every human and agent there. Over time, that visible work turns into knowledge the team can build on, and it lets people and agents act proactively toward a common goal.

For Marisol's department, this means having the fall planning decisions summarized in the shared space rather than in one teacher's private chat, so that spring planning has something to start from.